# Design note: evidence for a Claude Code value review

**Goal.** An organization on a Claude Team or Enterprise plan wants a picture of what Claude Code returns, drawn from the Analytics dashboard.

**Output.** Analytics > Claude Code has three tabs. Productivity supplies PRs (pull requests) and lines of code with Claude Code, adoption, total PRs per user, suggestion accept rate and lines of code accepted. Its leaderboard has an option to export users.

**Working habits.** The Usage tab refreshes daily. It reports users with skills, known MCP (Model Context Protocol) servers, top skills, top MCP servers, tool usage, feature adoption and sessions by agent type.

**Return on spend.** The Value tab shows estimated productivity lift, annual time recovered, cost per commit, cost per PR, cost per session, top spenders, spend concentration, automation leverage, observed metrics and calibrations. Each formula appears inline, and the inputs can be changed to match the organization's own assumptions. The review should therefore adjust the inputs first and record them beside any figure it quotes.

**Wider context.** The Analytics Overview page places this work among the organization's other Claude use. "What are the results?" lists PRs created next to designs created, file operations, conversations, MCP writes and estimated time saved. "How are they using Claude?" adds adoption level, product stickiness, skills with cost per use and number of uses, and connectors with user numbers plus read and write action counts. The "How agentic is their work?" metric in that section is in beta, so the review should label it that way.